**How to Enrich and Qualify Inbound Leads with Lusha in Claude**

This walkthrough is for a team that has inbound leads with incomplete records and uses the Lusha plugin from the Claude marketplace, a tool for finding and enriching B2B contacts and companies.

1. **Start with whatever identifies the person.** Lusha's email finder and phone lookup accepts a name and company, an email address or a LinkedIn URL. From one of these it gets emails, direct dials and mobile numbers. Revealing a contact uses Lusha credits, and the cost appears first.

2. **Fill the gaps in the record.** CRM enrichment adds missing emails, phones and firmographics, meaning descriptive facts about the company. When Lusha itself has no match, a feature called waterfall enrichment adds other sources.

3. **Ask for a ranking.** Lusha scores contacts and companies against three things: your ICP (ideal customer profile), your sales history and live signals. Each score comes with the reasoning behind it. Lusha's listing says this lets users "Qualify inbound leads in seconds."

4. **Push the completed records to the system your team uses.** The named destinations are Salesforce, HubSpot, Zoho, Pipedrive and SalesLoft.

5. **Save a shared copy if colleagues will need it.** The workspace tables feature stores results in a Lusha table that your team can reopen.